Consider a PHP service that uses the Anthropic PHP SDK and authenticates to the Claude API with a service account key scoped to the organization, instead of another option such as Workload Identity Federation. Its requests must also state a workspace ID. The same holds for a personal key with organization scope. The ID goes into a request header, and the name of that header is `anthropic-workspace-id`.